**We're moving our Claude batch jobs from the direct API to a cloud platform. I assume I need to restructure the payload for each one?**

The payload can stay as it is. The curl examples for creating a Message Batch on the Claude API, Claude Platform on AWS and Google Cloud (Anthropic managed) all send an identical body and the same `anthropic-version: 2026-10-21` header. The body is a `requests` array, where every entry pairs a `custom_id` with a `params` object of Messages API parameters:

```json
{
  "requests": [
    {
      "custom_id": "my-custom-id-1",
      "params": {
        "max_tokens": 1024,
        "messages": [{"content": "Hello, world", "role": "user"}],
        "model": "claude-opus-5-5"
      }
    }
  ]
}
```

The URL and the authentication are what change: an API key, AWS SigV4 signing or a Google access token. The AWS example also adds an `anthropic-workspace-id` header.